Starting an approval on a contract, or sending a contract out to be signed, can be done from inside Claude according to one listing in the Claude marketplace. Both actions depend on connecting Claude to the workspace where the contracts are kept. The listing that makes this claim is the one for the SpotDraft plugin.